**Rust, `anthropic` crate. Want one `match` that handles success, rate limits and timeouts, and passes everything else up. Example?**

This pattern for the Claude API Rust SDK covers all four outcomes. It assumes `client` is an `anthropic::Client` and `params` is a `MessageCreateParams`:

```rust
use anthropic::{ApiErrorKind, CallError};

match client.messages().create(params).await {
    Ok(message) => println!("{}", message.text()),
    Err(CallError::Api(error)) if error.kind() == ApiErrorKind::RateLimit => {
        eprintln!("Rate limited: {error}");
    }
    Err(CallError::Timeout(error)) => eprintln!("Timed out: {error}"),
    Err(error) => return Err(error.into()),
}
```

The guard on the second arm selects only API errors whose `kind()` is `RateLimit`. Other API errors fall through to the last arm, which converts the error with `.into()` and returns it to the caller. No arm inspects message text, and the SDK handles retries of failed requests on its own.